Because it is based on fundamental value creation, one valuation method is considered the most theoretically sound, according to the valuation reference of the initiating-coverage skill in Anthropic's financial-services GitHub repository. The method projects a company's future cash flows and takes their present value as the company's worth. Its name is Discounted Cash Flow analysis, usually shortened to DCF.